**Cloudinary connector: listing and usage tools**

Cloudinary's connector for Claude includes four tools whose names begin with list: `list-images`, `list-videos`, `list-files` and `list-tags`. Images, videos and files each get their own listing tool, and tags get the fourth. The connector also includes `get-usage-details`, the tool named for usage information. These five appear among the 22 tools on the connector's Claude marketplace page.